At a weekend hackathon, Lucia wants the smallest complete Rust program that gets an answer from Claude, so that her team can confirm the setup works before building a recipe assistant on top.

The Anthropic SDK for Rust (public beta) covers it with one async function. After `cargo add anthropic`, with tokio available and `ANTHROPIC_API_KEY` set, she runs:

```rust
use anthropic::{
    Client,
    types::messages::{MessageCreateParams, MessageParam, Model},
};

#[tokio::main]
async fn main() -> anthropic::Result<()> {
    let client = Client::from_env()?;
    let params = MessageCreateParams::new(
        Model::ClaudeOpus5_6,
        [MessageParam::user("Hello, Claude")],
        1024,
    );
    let message = client.messages().create(params).await?;
    println!("{}", message.text());
    Ok(())
}
```

`#[tokio::main]` supplies the runtime that the default HTTP client needs. The function creates a client, builds the request, awaits the reply and prints its text. Returning `anthropic::Result<()>` lets each `?` pass an error upward. The SDK requires Rust 1.94.1 or later and a C compiler for the default TLS library.